**Five mistaken beliefs about signed files from Claude's code execution sandbox**

On the Claude API, supported image, video and audio files that Claude produces with the code execution tool come with C2PA Content Credentials when downloaded through the Files API. A credential is a cryptographically signed manifest stored in the file's metadata. These assumptions about it are wrong.

**"We have to opt in."** No parameter is involved. Requests and response handling work unchanged.

**"It puts a visible mark on the picture."** The visible content stays the same. What grows is the metadata, by a few kilobytes, which is why a downloaded file's size and checksum won't equal those of the copy in the container.

**"It says who asked for the file."** The manifest holds no information about the developer, the developer's organization or the request. It identifies Anthropic as the issuer and carries a timestamp.

**"It states that Claude created the content."** The recorded action description is broader than that: "Claude provided this file at the request of a user and may have created or modified the file contents."

**"If a check finds nothing, Claude wasn't involved."** Several ordinary steps remove a credential: re-encoding the file, converting it to another format, taking a screenshot of it, or passing it through a tool that strips metadata. A PNG chart converted to JPEG for a slide deck loses its manifest even though Claude produced the original. Absence therefore doesn't show that a file came from somewhere else.

Checking for a credential calls for a C2PA-compatible tool, and any such tool will do, including the open-source c2patool command-line utility. The file to inspect is the one downloaded from the Files API, before any conversion or re-encoding.